**Ready-made images for mixed processor architectures**

Nadia's cluster has both x86 and Arm nodes, and she was preparing to build her own containers for self-hosted Claude Managed Agents sandboxes twice over.

Each `sandboxes-vX.Y.Z` release already publishes two multi-platform images, for `linux/amd64` and `linux/arm64`, tagged with the release's version:

```
us-docker.pkg.dev/anthropic-public-registry/sandboxes/cma-dispatcher
us-docker.pkg.dev/anthropic-public-registry/sandboxes/cma-sandbox
```

`cma-dispatcher` contains the dispatcher binary, which gives each session its own sandbox, on a distroless base with a CA bundle and nothing else. `cma-sandbox` is what a session's pod runs: Alpine with `bash`, `curl`, `jq`, the `fetch.sh` and `worker.sh` scripts, and the `ant` CLI binary. To learn which `ant` she is getting, Nadia checks the release notes, which name it; `image/Dockerfile` in the `sandboxes/` directory pins it. She can use the published images on both kinds of node.